A customer support lead plans to publish several how-to videos in her company's help center. Before choosing a tool, she has two questions: does anything check each video before it reaches her, and what kind of file will she receive?

The marketplace listing for Video Creation Skills, a plugin for Claude, speaks to both. According to the listing, the plugin "reviews every video against automated quality gates and exports MP4s." A quality gate is a check that work is measured against, and here the gates are automated. The listing says "every video," so by its account the review applies to each of her tutorials, as it would to a concept explainer, product demo, launch clip or 9:16 reel. On the second question, the export format is MP4, so those are the video files she would upload.